**Field reference: the opening exchange of a Claude Messages API tool loop**

A tool loop is the sequence of requests in which Claude asks for a tool and your code returns the result. The entries below cover its first request and first response.

*Request fields*

```json
{
  "model": "claude-opus-5-6",
  "max_tokens": 4096,
  "tools": [{
    "name": "get_weather",
    "description": "Get the weather forecast for a city.",
    "input_schema": {
      "type": "object",
      "properties": { "city": { "type": "string" } },
      "required": ["city"]
    }
  }],
  "messages": [{ "role": "user", "content": "What should I pack for Lands End today?" }]
}
```

- `model` and `max_tokens`: here `claude-opus-5-6` and `4096`.
- `tools`: an array of definitions. Each definition has a `name`, a `description` and an `input_schema`; this schema requires one string, `city`.
- `messages`: the conversation, which at this stage is the user's question.

*Response fields*

```json
{
  "id": "msg_014p7gG3wDgGV9EUtLvnow3U",
  "role": "assistant",
  "content": [
    { "type": "thinking", "thinking": "", "signature": "EosnCkYICxIMMb3L" },
    { "type": "tool_use", "id": "toolu_01T1x1fJ34qAmk2tNTrN7Up6",
      "name": "get_weather", "input": { "city": "San Francisco" } }
  ],
  "model": "claude-opus-5-6",
  "stop_reason": "tool_use",
  "usage": { "input_tokens": 610, "output_tokens": 74 }
}
```

- `id`, `role`, `content`, `model`, `stop_reason` and `usage`: these appear in each response of the loop. `role` is `"assistant"`, and `usage` reports `input_tokens` and `output_tokens`.
- `content`: in this exchange `claude-opus-5-6` thought, called the tool and stopped, so a `thinking` block comes before a `tool_use` block.
- The `tool_use` block: `type` marks it as a call, `id` identifies that call, `name` says which tool, and `input` is an object holding the arguments.
- `stop_reason`: the value `"tool_use"` reports that the response ended on a tool call.

Two different identifiers appear here. The top-level `id` (`msg_014p7gG3wDgGV9EUtLvnow3U`) belongs to the message, while `toolu_01T1x1fJ34qAmk2tNTrN7Up6` belongs to the tool call.